**Q: Our legal team wrote its own internal policy for classifying workers. I'd think the employment-legal worker-classification skill would use that first and still tell us if it clashes with the law. Is that right?**

That is right, provided the policy is recorded in the plugin's configuration file, `~/.claude/plugins/config/claude-for-legal/employment-legal/CLAUDE.md`. When that file contains the company's house classification policy, the worker-classification skill in Anthropic's employment-legal plugin tells Claude to apply the policy first.

The house policy does not replace the legal research. Claude still researches the classification test that operates for the jurisdiction and purpose, and it is instructed to flag any tension between the company's policy and that researched test.